While trimming responses from her MCP server, platform engineer Yetunde learned that Claude pays no attention to a few header settings in her team's deployment instructions. She stripped those settings from the listing that the server sends but left them in the file.

Her instructions are a skill served with Skills over MCP, and the header is the YAML frontmatter of `SKILL.md`. Each `skills/list` entry has a `frontmatter` object, which must have the same fields and values as `SKILL.md`. Claude does ignore fields such as `allowed-tools`, `hooks`, and `model`, but they must be kept in the entry anyway, so Yetunde restores them.

To test, she adds the server in Claude Code under the name `docs` and enters `/docs:<skill>` at the prompt. A failed check names the size, checksum (`digest`), or header (frontmatter).